**Q: I figure I shouldn't trust a number that a user typed into my plugin's `.local.md` file. Is checking it the recommended practice?**

Yes. The plugin-settings skill in the plugin-dev plugin (anthropics/claude-plugins-official) advises Claude Code plugin authors to validate values read from a settings file. Its example reads `max_value` from the YAML frontmatter, held in `$FRONTMATTER`. It checks that the value matches `^[0-9]+$`, meaning digits only, and that it lies between 1 and 100:

```bash
MAX=$(echo "$FRONTMATTER" | grep '^max_value:' | sed 's/max_value: *//')

# Validate numeric range
if ! [[ "$MAX" =~ ^[0-9]+$ ]] || [[ $MAX -lt 1 ]] || [[ $MAX -gt 100 ]]; then
  echo "⚠️  Invalid max_value in settings (must be 1-100)" >&2
  MAX=10  # Use default
fi
```

A bad value produces a warning on stderr, and the script falls back to a default of 10.